Suppose your latest interactive `claude` session on a Mac ran in Ghostty. The next `claude-cli://` link you open will appear in Ghostty too, and the same reuse applies to iTerm2, kitty, Alacritty, WezTerm and Terminal.app. The choice follows whichever terminal held the last interactive session, which is how the Claude Code deep link handler selects a terminal on macOS.